**Worked example: a one-off provisioning script for Claude Managed Agents in PHP**

Suppose an installer has to create its Managed Agents resources from PHP. Programmatic provisioning like this is the case that in-code creation is meant for. The script below runs once, at install time, on PHP SDK 1.0.0 or later.

```php
use Anthropic\Client;
use Anthropic\Beta\Agents\BetaManagedAgentsAgentToolset20260401Params;
use Anthropic\Beta\Agents\BetaManagedAgentsWebFetchToolConfigParams;
use Anthropic\Beta\Agents\BetaManagedAgentsWebSearchToolConfigParams;

$client = new Client();

$environment = $client->beta->environments->create(
    name: 'my-dev-env',
    config: ['type' => 'cloud', 'networking' => ['type' => 'limited', 'allow_package_managers' => true, 'allow_mcp_servers' => true]],
);

$agent = $client->beta->agents->create(
    name: 'Coding Assistant',
    model: 'claude-opus-5-6',
    system: 'You are a helpful coding assistant.',
    tools: [
        BetaManagedAgentsAgentToolset20260401Params::with(
            configs: [
                BetaManagedAgentsWebFetchToolConfigParams::with(enabled: false),
                BetaManagedAgentsWebSearchToolConfigParams::with(enabled: false),
            ],
        ),
    ],
);

echo "{$environment->id}\n{$agent->id}\n";
```

The first call produces an environment whose ID begins with `env_`. Its `config` asks for a `cloud` environment with `limited` networking, and it sets the two boolean flags `allow_package_managers` and `allow_mcp_servers` to `true`.

The second call creates the agent, the reusable object that holds the model, system prompt and tools. Both web tools are switched off because a coding assistant, as described here, does not need the web. This step has to happen before any session is started, since a session can only refer to an agent that already exists.

Both printed IDs are then saved in the application's configuration. Agents persist after the script exits, so the agent ID remains the handle for all later work. At run time the application only starts sessions:

```php
$session = $client->beta->sessions->create(
    agent: $storedAgentId,
    environmentID: $storedEnvironmentId,
);
```

Here `$storedAgentId` and `$storedEnvironmentId` are the saved values. Each subsequent `sessions->create` call receives the same agent ID. The `agents->create` call stays in the installer; in production it must never run in the request path, which is the code that executes for each incoming request.